**Message Threads and ZDR eligibility**

Message threads, the Claude Messages API beta enabled with the `message-threads-2026-08-12` header, are not ZDR eligible. The feature works by keeping a conversation on the server for a short time, so that a continue request with `previous_message_id` sends only new messages. The ineligibility is limited to threads themselves: using message threads does not affect your use of other ZDR eligible features.